**A `--format json` flag or an "export" sub-agent**

A `--format json` flag and a separate "export" sub-agent are the two patterns that Anthropic's agent-sdk-workshop names for letting one agent offer both prose and JSON. The "export" sub-agent is a secondary agent that converts the prose briefing into the structured shape. According to the workshop, many production agents support both formats. The JSON side relates to structured outputs in the Claude Agent SDK, where the model's JSON is validated against a developer-defined schema.